The Evernote plugin, listed in the Claude marketplace, connects Evernote to Claude and includes tools for both notes and tasks. Its note tools include these six:

```
create_note
get_note
edit_note
delete_note
restore_note
move_notes
```

Its task tools include these three, which relate to the tasks kept inside notes:

```
create_task
get_task
delete_task
```